**Just finished the no-gap switch on our Claude Enterprise MCP tunnel host. What should the end state look like, so I can verify it? Is the old Docker Compose project still around somewhere?**

The old project is gone, because the last step removes it as well as stopping it. That step also writes the new project's name to `.env` in the install's deployment directory, as the value of `COMPOSE_PROJECT_NAME`.

To check, run this from that directory without a `-p` flag:

```bash
docker compose ps
```

It lists the containers of the new project, the second one that you started during the change. The `OLD` and `NEW` shell variables that held the two project names are cleared by then, since the final command ends with `unset OLD NEW`.